On Monday, a product marketer named Hye-jin shared a launch note with three colleagues. By Wednesday they have all weighed in, and she wants Claude's help with the next draft without pasting each response into the chat.

Because she shared the note through Jetpost, a plugin in the Claude marketplace, the feedback is already in one place. In Jetpost, teammates reply, comment and edit in the same note. The plugin's listing says that Claude can read the replies and pick up where the thread left off. Hye-jin only has to ask, and the listing offers a prompt for this case: "What did my team say about the launch note?" Claude can then read what her colleagues wrote and continue the work from the point the discussion reached.